**Can I reinstall the Claude Science desktop app on a new laptop?**

*I've set it up several times before. I was an existing user, so presumably there's still an installer for people who are reinstalling or switching machines?*

There isn't. The Claude Science desktop app is no longer offered for download, and that includes downloading it to install it again or to put it on another computer.

Access to the app has ended as well: on December 16, 2026 for Pro, Max, Ultra and Team plans, and on January 8, 2027 for Enterprise plans. Claude Science is now in Claude. Work you saved in the desktop app won't be deleted, but it won't move automatically, so add it to Claude at claude.ai/move-claude-science.